A mainframe stack with no local runtime, or a codebase with no build system, cannot have a whole project built as a test. The code-modernization plugin for Claude Code treats that situation as a fact and not a failure: equivalence between old and new code then rests on recorded traces. An attempted compile or build that breaks is different. Claude must show the real error and explain its cause, whether an unresolvable dependency on the standard feed, an absent dialect flag, or a missing include path or copybook. The plugin's `modernize-preflight` command rates such a failure as the most valuable thing it produces.